Two openings are acceptable for a Claude Cookbooks notebook and one is not. A writer can start from the problem that the notebook solves or from the value that it delivers, while starting from the machinery being built is the approach to avoid. This rule for introductions belongs to the style guide of the cookbook-audit skill in anthropics/claude-cookbooks, which says, "You can lead with a problem, or a value, but not with the machinery."